**Q: In the research assistant from the Code with Claude session "Making agentic workflows trustworthy and verifiable with a custom DSL," a single model writes a plan in a general-purpose language and then runs it itself, right?**

No. According to the session's description on claude.com, the work is divided. One component outputs the plan, and it does so in a custom Turing-incomplete programming language. Turing-incomplete means the language cannot express every possible computation, unlike a general-purpose language. A second, separate component interprets that plan. The concrete tasks are then executed by what the description calls a "quiver of models," meaning several models rather than one. Planning, interpretation and execution are therefore three distinct roles in this agentic research assistant.